Claude Code Action's development setup, as described in the CONTRIBUTING.md of anthropics/claude-code-action, has three steps. The contributor forks the repository on GitHub and clones that fork, installs dependencies with Bun, and exports an Anthropic API key as the environment variable `ANTHROPIC_API_KEY`. In the commands below, `your-username` and `your-api-key-here` are placeholders.

```bash
git clone https://github.com/your-username/claude-code-action.git
cd claude-code-action
bun install
export ANTHROPIC_API_KEY="your-api-key-here"
```